**What to test before the first wave moves**

Does spend show up as expected in the provider's billing console, and can costs be reported per user? Can a developer resume a Claude Code CLI session? Does web search work on every network people use, do all connectors function, and what appears when a request is flagged? An organization leaving Claude Enterprise for Claude Desktop on 3P (third-party provider) checks these, plus the import and the Primary Owner's history, with a varied group: where relevant, someone from every identity group, a user of every restricted model, and a CLI developer. That trial run is the pilot in Phase 4.